Members who need to attest, read attestation comments, or check results for their organization in claude.ai all start in the same place. They open **Organization settings** and choose the item labeled **Security posture**, or go straight to claude.ai/admin-settings/security-center. The heading on the screen that loads does not repeat the menu label: it says **Security Center**. A member whose roles grant no access cannot see it.